**Q: Going from the Claude Code SDK to the Claude Agent SDK is purely a rename, isn't it? I was planning a find-and-replace on the package name and nothing more.**

Plan for a bit more than that. Claude Agent SDK v0.1.0 introduced breaking changes for people migrating from the Claude Code SDK, with the aim of improving isolation and making configuration explicit. In Python, the options type `ClaudeCodeOptions` became `ClaudeAgentOptions`. In both TypeScript and Python, the SDK stopped using Claude Code's system prompt by default and uses a minimal one instead. Do your find-and-replace, then review those changes against your code and make whatever edits they call for.